**Always-on thinking in Claude Opus 5.6**

Thinking is active on each Messages API request to Claude Opus 5.6, whether the request sets the `thinking` type to `"adaptive"` or omits the parameter. As a result, `thinking` blocks can lead the content of any response. Claude Opus 4.8, 4.7, 4.6, 4.5 and 4.1 differ: on those models thinking stays off unless the request asks for it.